Showing a video frame in a WinForms picture box takes a thread check first, because the C++/CLI wrapper around the native Zoom Video SDK fires its frame event from a native background thread. In the Windows guide of the partner-built Zoom plugin, the `VideoFrameReceived` handler has two branches. One marshals the update to the UI thread:

```csharp
BeginInvoke(new Action(() => pictureBox.Image = e.Frame));
```

The other simply runs `pictureBox.Image = e.Frame;`. The choice depends on `InvokeRequired`: a true value selects the `BeginInvoke` branch, and a false value selects the direct assignment.